**Fixing a Managed Agent that uses fast mode on Opus 4.8**

*Several of our Claude Managed Agents are configured with `speed: "fast"` on Claude Opus 4.8. We want to keep the model. What do we change?*

Fast mode was removed for Claude Opus 4.8 on November 30, 2026, so update every agent with that setting. In the update, send a `model` object that leaves out `speed`, and repeat in it any settings you want to keep.

There is a second step that is easy to miss. The update creates a new agent version, and to put that version to use you make the same changes that you would make when a model is retired.